Avoiding a native rebuild of the bot UI on every platform is one reason to wrap a Zoom Virtual Agent web campaign for mobile. Another is needing the native app to receive callbacks on exit or support handoff without giving up the web bot logic. A third is having a campaign-based web embed already in place and needing mobile to behave consistently. The partner-built Zoom plugin for Claude, in anthropics/knowledge-work-plugins, lists these three cases as the times to use its "Virtual Agent Campaign Web and Mobile Wrapper" flow.